**Three jobs, one server**

Priya builds an internal assistant for a furniture retailer with the Claude Agent SDK in TypeScript. It must query the orders database, call the company's API gateway and draw a stock chart. She has started setting up a separate server for each job, assuming unrelated functions need to live apart.

They don't. The Agent SDK exposes custom tools, meaning her own functions that Claude can call, through an in-process MCP server, and one such server can hold a database tool, an API gateway tool and an image renderer side by side. She defines each with `tool()` and lists all three together:

```typescript
import { createSdkMcpServer } from "@anthropic-ai/claude-agent-sdk";

// queryOrders, callGateway and renderChart are each defined with tool()
const storeServer = createSdkMcpServer({
  name: "store",
  version: "1.0.0",
  tools: [queryOrders, callGateway, renderChart]
});
```

The server then goes into `mcpServers` in the options of `query()`, as `mcpServers: { store: storeServer }`. Python developers build the same kind of server with `create_sdk_mcp_server`.